**Actions in the email-agent demo (Claude Agent SDK)**

An Action, in the email-agent demo of the `anthropics/claude-agent-sdk-demos` repository, is a highly specific, executable operation that the user triggers with one click in the chat interface. The demo's Actions Specification (v2) gives this definition. Actions are deeply personalized: each one reflects the user's actual workflow, vendors, customers and business processes. An example is "Forward bug reports to engineering team with priority assessment", which names both the recipients and the extra work to perform.